**Q: Newbie question: when I run evals on my Claude Code plugin, does Claude work inside my project folder with my usual setup?**

It doesn't. Every run of `claude plugin eval` gets three temporary things of its own: a home directory, a working directory, and a Claude Code configuration. The agent under test, meaning the Claude session that answers the case's prompt, runs in that temporary environment as a `claude -p` child process with your plugin loaded. The process still executes on your machine and as you. Write your cases with this in mind, since personal and project Claude Code configuration files don't load there, and most of your shell environment is withheld as well.